Some users convert after seeing an ad without ever clicking it; counting them shows the influence of display or awareness campaigns, and the count is called view-through conversions. Ad fatigue risk is read from the average number of times a user sees an ad, called frequency. Ad-keyword-landing page alignment is read from Google's 1-10 relevance rating, Quality Score, which applies to search. The performance-report skill in the marketing plugin of Anthropic's knowledge-work-plugins repository describes all three.